A Python script and a TypeScript service that both call Claude Models on Google Cloud (Anthropic managed) each need a package that provides the beta `AnthropicGoogleCloud` SDK client. The two languages get it in different ways. Python installs `anthropic[google_cloud]` with pip, and TypeScript installs the package `@anthropic-ai/google-cloud-sdk` with npm.

```bash
# Python
pip install -U "anthropic[google_cloud]"

# TypeScript
npm install @anthropic-ai/google-cloud-sdk
```